Once her posting schedule is drafted, Amara, who runs a pet grooming salon, expects pictures immediately. She is asked about photos and headlines instead, and wants to understand the sequence.

The social-content-engine skill in Anthropic's small-business plugin sets this order for Canva generation:

1. Build the calendar.
2. Inventory every autofill field (each text or image space in a template) slot by slot.
3. Upload missing product images.
4. Confirm all field values with the owner.
5. Generate designs in parallel, with every field pre-populated.

The skill's gotchas file names the shortcut to avoid: firing all `POST /autofills` calls in parallel right after building the calendar. In its example, half the designs come back with empty image placeholders because product photos weren't uploaded first. Canva renders those gaps silently, so Amara's answers are gathered before generation starts.